**Lab notebook: chasing lost reasoning in a plugin-based agent**

*Setup.* This illustrative session tests a Claude API agent on Claude Mythos 5.1, a model with preserved thinking: each `thinking` block stays valid only while the system prompt, tools and messages before it are resent unchanged. The agent declares code execution, an MCP connector and two local tools. Captures sit in `captures/`, one conversation to a file.

*Entry 1, safety.* Replaying will not run the local tools; their results are part of the recording. Code execution and the MCP connector are server-side, as is web search, and would run again if called. `drop_block_probe.py` handles this by sending `tool_choice` as `none` on any request that declares tools. I left the tool list intact. The check ignores `tool_choice` but compares the tool set, so removing a tool would produce `tool_set_changed` on every request.

*Entry 2, measurement.* With the spend approved, I ran the `drop_block` replay:

```text
python3 shared/preserved-thinking-migration/drop_block_probe.py captures/ --yes --json probe.json
```

Several conversations lost blocks.

*Entry 3, error text.* I wanted the API's wording, so I reran with `prefix_mismatch_behavior` at "error":

```text
python3 shared/preserved-thinking-migration/drop_block_probe.py captures/ --yes --mode error
```

The 400s identified the rejected blocks but no code location, which no response surface provides.

*Entry 4, cause.* The unpublished `anthropic-thinking-prefix-mismatch` header happened to be present, and its `pattern` and `changed_validated` fields pointed at the tools. I treated that as a hint only. A diff of two consecutive requests showed one added tool. A scan of the code found the author of the edit: a handler that extends the tool list when a plugin connects.